**Building a lookup table of cloud to beta header for Claude's fallback credit. How many distinct rows do I really need?**

Two rows cover all seven platforms. Fallback credit is the beta Messages API feature that lowers the cost of retrying a refused request on another model, and its valid headers split like this:

- **Four choices:** the Claude API, Claude Platform on AWS, Claude Models on Google Cloud (Anthropic managed) and Microsoft Foundry. Use `fallback-credit-2026-07-01`, `server-side-fallback-2026-07-01`, `fallback-credit-2026-06-01` or `server-side-fallback-2026-06-01`.
- **Two choices:** Amazon Bedrock, Amazon Bedrock (bedrock-runtime) and Claude Models on Google Cloud (Google managed). Use `fallback-credit-2026-07-01` or `fallback-credit-2026-06-01`.

Keep the supported models in a separate table, because platforms in the same header group can list different models.